**Would fast mode fix our slow Claude API summaries? They run long, and the agent narrates between every tool call.**

Fast mode is a second step. When long visible output dominates the wait, begin by writing less: specify an output shape, use structured outputs and drop the commentary between tool calls. Only then look at producing output faster, either through fast mode, which costs more, or by changing the model. The trimming has risks of its own. An output shape can cut content the task needs, and in an agent, shorter replies change what happens next. Because these changes alter what Claude writes across a task, test them on your whole eval, not on a single timed request.